Someone looking on the Claude marketplace for an AI agent devoted to Japanese legal work will find a plugin whose listing says it is legal-specialized and rests on one of the largest legal databases in Japan. Both the specialization and the size of the database are the listing's own description. The plugin is Legal Brain Agent, called 「LegalBrain エージェント」 in its Japanese text, and its page is claude.com/marketplace/plugins/legal-brain-agent.